Planning how long an integration can stay on one Claude model means looking at its release date, its status and its retirement window. A release on December 21, 2026, a listing as Active (latest) and a retirement that comes no earlier than December 21, 2027 together describe Claude Opus 5.6. Code that calls `claude-opus-5-6` on the Claude API therefore has at least a year from launch before retirement can happen.